**Q: I'm using the Claude SDK's tool runner to handle tool calls for me. Can I see output as it's generated, or do I only get whole messages?**

You can stream. The tool runner, a beta SDK helper that runs your tools and manages the request/response loop with Claude, lets you process each turn's response incrementally. With streaming enabled, every iteration of the runner hands you a stream object for one API call, and you iterate that object for events. Your code ends up with two levels: the outer loop walks through turns and the inner loop walks through events. In Python, with a runner created using `stream=True`, it looks like this:

```python
for message_stream in runner:      # one per API call
    for event in message_stream:   # events within that call
        print("event:", event)
```